Mid-conversation system messages, the Claude Messages API feature for adding system instructions inside `messages`, span five model families:

- Opus: `claude-opus-4-8`, `claude-opus-5`, `claude-opus-5-5`, `claude-opus-5-6`
- Sonnet: `claude-sonnet-5-5`, `claude-sonnet-5-6`
- Haiku: `claude-haiku-5-5`
- Fable: `claude-fable-5`, `claude-fable-5-1`, `claude-fable-5-2`
- Mythos: `claude-mythos-5`, `claude-mythos-5-1`, `claude-mythos-5-2`

Mid-conversation tool changes, in beta, run on these same models. For any model without support, the options are migrating to a supported model or using the top-level `system` field.